**What goes in marketplace.json for design system plugins?**

*Setting this up for Claude Desktop on 3P. Also, can the plugin be a submodule? Our brand files live in another repo.*

It can't. The `source` of each plugin is its folder, which has to be in the same repository as the marketplace and can't be a Git submodule. Move the files in, then write `.claude-plugin/marketplace.json`:

```json
{
  "name": "acme-brands",
  "owner": { "name": "Acme" },
  "plugins": [
    {
      "name": "acme-design-system",
      "source": "./acme-design-system"
    }
  ]
}
```

The top-level `name` identifies the marketplace, and `plugins[].name` identifies the plugin. Neither may contain spaces. Put your company or team in `owner.name`. The value in `plugins[].name` must also appear as the name in that plugin's `plugin.json`.